The AUTONOMAD plugin for Claude, a travel plugin in the Claude marketplace, provides five search tools among the tools on its listing:

```
search_hotels
search_flights
search_activities
search_events
search_dining
```

Each name begins with `search_` and ends with the category it covers: hotels, flights, activities, events or dining.